**Text that keeps reappearing in a session**

Looking across the requests that an AI application sends to Claude during one session often reveals the same text again and again. The system prompt may accompany many calls, the conversation history travels with each new message, and a large document under analysis may be included repeatedly. These recurring pieces are what make it valuable to save Claude's computational work on an input and reuse it. For Claude with Amazon Bedrock, that reuse is provided by prompt caching.